A federated token in Claude Platform's Workload Identity Federation (WIF) acts as a service account, and it has limits that a user's token lacks. It cannot set `organization_role` to `admin` on a service account, whether the account is new, existing, or already `admin`. That role is set with an interactive token (from your own login) or in the Claude Console. Inviting, changing or removing organization admins is also closed to federated tokens.